The next contract renewal is the end date for the two-seat billing model found on some existing usage-based Claude Enterprise plans. Until that renewal, an affected organization keeps its current seat types and pricing, but it can't carry the model beyond it. The way to check whether this applies is to open Organization settings > Members and look at the seat labels, which on these plans read Chat and Chat + Claude Code.